When the Monday schedule fires for Field monitor, a Claude Managed Agents quickstart, the request that starts the agent's work has to be written in advance. It is stored in the deployment YAML rather than in the agent's instructions, as a user message wrapping a text block. The key that holds this kickoff prompt is `initial_events`:

```yaml
initial_events:
  - type: user.message
    content:
      - type: text
        text: |-
          Run your scan for the past 7 days and write this week's digest.
```